**Preparing a Zoom meeting UUID for a URL in code**

To place a Zoom meeting UUID in a REST API path, code first checks for a leading `/` or an embedded `//`. If either is found, the encoder is nested inside itself; all other UUIDs take a single call.

```javascript
encodeURIComponent(encodeURIComponent(uuid))
```

```python
from urllib.parse import quote

quote(quote(uuid_str, safe=''), safe='')
```

The Zoom Plugin for Claude wraps this logic in two example functions, `encodeUUID` for JavaScript and `encode_uuid` for Python.